Promotions, design regions and drafts all turn up in the names of ecommerce tools in one Claude marketplace plugin for custom merch. Three names mention a draft: `ecommerce_add-draft-colors`, `ecommerce_add-draft-sizes` and `ecommerce_apply-draft-to-product`. Another, `ecommerce_add-design-region`, mentions a design region, and `ecommerce_activate-promotion` mentions a promotion. These five are among the tools listed for the Fourthwall plugin for Claude.